A tool that gets run in the background is declared no differently from a tool that gets an immediate answer in Anthropic's async tool loop tutorial for the Claude Messages API. Both carry the usual `name`, `description` and `input_schema`, and nothing in either definition marks it as async. The quick one looks like this in Python:

```python
{
    "name": "list_packages",
    "description": "List the packages in the repository.",
    "input_schema": {"type": "object", "properties": {}},
}
```

Its slow counterpart, `run_tests`, uses those three keys too. After both, the tools list ends with the wait tool, type `wait_20261101`.